**Undoing a failed deploy from a Claude Code slash command**

To return to the earlier version automatically when a deployment fails, a slash command can capture the current version before it changes anything, using bash execution: `` !`current-version.sh` ``. It then runs `` !`deploy.sh` `` and tests the exit status with `[ $? -ne 0 ]`. If that test is true, the command announces "DEPLOYMENT FAILED", calls `` !`rollback.sh` `` and tells the user to check the logs for details. These scripts are stand-ins for illustration. The plugin-dev plugin's command-development skill, in the anthropics/claude-plugins-official repository, names this pattern "Rollback on Failure" in its advanced-workflows.md reference.